A team that writes in Python, TypeScript, C# or one of several other languages can reach Claude through a library made for that language. In Ruby, after `bundle add anthropic`, a request to the Claude Messages API looks like this:

```ruby
require "anthropic"

client = Anthropic::Client.new

message = client.messages.create(
  model: Anthropic::Model::CLAUDE_OPUS_5_6,
  max_tokens: 1000,
  messages: [
    { role: "user", content: "Suggest search terms for solar power news." }
  ]
)
```

Claude Platform calls these libraries client SDKs and keeps reference documentation for them under the name Client SDKs.